# Why 2, 4 and 10 seconds: the timing budget of a Linked billing refresh

Refreshing a customer's OAuth token in Linked billing (Claude Platform OAuth, currently a beta service) replaces the refresh token that was sent. `auth.claude.com` allows one repeat of the replaced token within 30 seconds, for an answer that got lost. Past 30 seconds, a repeat ends the connection. The constants in Anthropic's Python sample are chosen around that window:

```python
import httpx2  # comes with the Anthropic SDK

REQUEST_TIMEOUT = httpx2.Timeout(10, connect=2)
SECOND_REQUEST_DEADLINE_SECONDS = 4

response = httpx2.post(TOKEN_URL, json=request, timeout=REQUEST_TIMEOUT)
```

**Two seconds** is the limit for establishing the connection, and **ten seconds** is the limit for receiving an answer.

**Four seconds** is the latest moment, measured with `time.monotonic()` from the first send, at which the identical request may go out once more. The value has to stay below the 10-second read timeout. A request that timed out might still be running, and by then the deadline has passed, so it's never repeated. If you change either number, keep that ordering.

Which responses qualify for the single resend? The `is_lost()` check says that any `5xx` does, since the refresh may have taken effect before the error. One pattern is excluded because it's a plain refusal: status `503`, a `retry-after` header, and `"type": "error"` at the top level of the JSON body. All three must be present, and a `503` with only one of the two marks counts as lost.

When the deadline is missed, or the second request hits a transport error or returns anything but `200`, the stored tokens stay marked on hold and the sample raises `RefreshOnHoldError`. A generic retry policy doesn't respect this budget, so none should wrap the call: a late retry costs the customer's link.